A game studio's build bot answers Claude's build request with the words "Build started, will report back." Twenty minutes later it sends the build log as a second answer to the same request and gets an error.

On the Claude Messages API, the wording of `content` doesn't make a call async. A `tool_result` with no `status` field is final, even when its text says that the work has only begun. The call was therefore never async, and the second result returns the 400 error ``unexpected `tool_use_id` found in `tool_result` blocks``.

For this conversation, the developer drops the late result and can return the log from a later tool call. For future builds, the bot should use async tools: answer the custom tool's call first with `status: "running"`, which allows more than one result for that call.